**Q: Self-hosted runner: is there a flag for the host of the orchestrator's health and metrics pages?**

There is, as of Claude Code 2.1.334. That release gave the orchestrator of the self-hosted runner a `--health-host` option, which Anthropic's changelog shows with the loopback address as its value:

```bash
--health-host 127.0.0.1
```

The option belongs to the orchestrator, and it applies to both the health page and the metrics page. If your self-hosted runner predates 2.1.334, update it before adding the flag to the orchestrator's command line.